# How to create a workspace and add members with the Claude API beta endpoints

These steps use the organization endpoints in the Claude API beta reference.

**1. Create the workspace.** Send `POST /v1/organizations/workspaces`. A `GET` on the same path lists the workspaces. Later, `GET /v1/organizations/workspaces/{workspace_id}` retrieves this one, a `POST` to that path updates it, and `POST /v1/organizations/workspaces/{workspace_id}/archive` archives it.

**2. Add workspace members.** These members are addressed by `user_id`:

```
POST   /v1/organizations/workspaces/{workspace_id}/members
GET    /v1/organizations/workspaces/{workspace_id}/members
GET    /v1/organizations/workspaces/{workspace_id}/members/{user_id}
POST   /v1/organizations/workspaces/{workspace_id}/members/{user_id}
DELETE /v1/organizations/workspaces/{workspace_id}/members/{user_id}
```

In order, the calls create a member, list the members, and then retrieve, update or delete a single member.

**3. Get the right token before adding service accounts.** The endpoints for service account workspace members require an OAuth access token with the `org:admin` scope. Admin API keys are not accepted. One way to obtain the token is this command, and the other is a workload identity federation rule:

```
ant auth login --scope org:admin
```

**4. Add service account members.** They have their own path, addressed by `service_account_id`. A `POST` to `/v1/organizations/workspaces/{workspace_id}/service_accounts` creates a service account workspace member, and a `GET` there lists them. On `/v1/organizations/workspaces/{workspace_id}/service_accounts/{service_account_id}`, use `GET` to retrieve one, `POST` to update it and `DELETE` to delete it. The token requirement from step 3 applies to all five of these calls.